Rafael, who teaches an evening programming class, has just installed a plugin for building servers that work with Claude. He plans a live demo tonight and needs to know exactly what to type to get it going.

The plugin is Anthropic's `mcp-server-dev`, and it offers two ways to start. The first is plain language: asking Claude to "help me build an MCP server" triggers the entry skill, `build-mcp-server`. The second is to invoke that skill directly with a command:

```
/mcp-server-dev:build-mcp-server
```

The command combines the plugin name and the skill name, separated by a colon. Both routes lead to the same skill, which asks what is being connected, who will use it, how big the action surface is and whether in-chat UI is needed, then recommends a path. Rafael can show his students either route.